For years, a small firm's trademark partner has refined one house letter for telling copycats to stop, and he does not want new drafts to look like they came from somewhere else. He asks whether an automated draft can follow his layout.

The cease-desist skill in Anthropic's ip-legal plugin, from the claude-for-legal repository, addresses this when it loads context. It tells Claude to read any cease-and-desist (C&D) template or enforcement playbook referenced in the practice profile's seed documents and to match its structure. The practice profile is the file at `~/.claude/plugins/config/claude-for-legal/ip-legal/CLAUDE.md`. The condition matters: the instruction covers a template or playbook that the seed documents reference. If the partner's letter is referenced there, a draft from `/ip-legal:cease-desist --send` is meant to follow its structure, and it remains a draft for attorney review.